A product lead's workspace holds many hosted agents, but the support team's tooling needs just two of them. She asks whether Anthropic's example server can be narrowed so that its access token reaches only those two.

It can, with `ALLOWED_AGENT_IDS`, a variable that is new in the claude-quickstarts version of the Managed Agents MCP server (`managed-agents/mcp-server-typescript`). The server is an example for Claude Managed Agents, Anthropic's hosted runtime for stateful, tool-using agents.

When `ALLOWED_AGENT_IDS` is unset, the token reaches every agent in the workspace, just as it did in the old `cma-mcp` version. Setting it to a comma-separated list limits the server to those agents:

```
ALLOWED_AGENT_IDS=<first agent ID>,<second agent ID>
```

Because the unset behavior is full workspace reach, she has to set the variable explicitly to get the restriction.